Keeping the turns that arrived during summarization comes down to a slice assignment in Python. Writing to `history[:sent]`, where `sent` counts the messages that were submitted, overwrites the front of the list and leaves the rest alone.

```python
def swap_in(history, summary, sent):
    if summary.stop_reason == "compaction":
        history[:sent] = [{"role": "assistant", "content": summary.content}]
```

The program calls this function at the start of a turn when `pending.done()` reports that the summary request has finished, ahead of that turn's Claude API call. An ordinary compaction loop would overwrite everything; this partial replacement belongs to background compaction (beta).